Before she lists a course in the district's professional development catalog, coordinator Lina has to write down what teachers will be able to do once they finish it. A teacher leader has proposed the Claude Academy course AI Fluency for pK-12 Train the Trainer, and the form has a blank box labeled "outcomes."

The course states three learning goals that Lina can enter. By the end, learners can see how the Train the Trainer kit connects to the course AI Fluency for pK-12 Educators. They can understand why educator voice belongs at the center of AI decisions. They also know what is in the kit and how to use it to run a session of their own. Those three outcomes tell Lina that the course suits educators who plan to facilitate.